**Why an imported MCP server fails or loses a limit**

A local MCP server imported into Claude Desktop on third-party (3P) can fail to work, or can run free of a limit that the user had defined in an environment variable. The reason is that an export never contains the values of these servers' environment variables, and the gap lasts until the user types them in on the new device. Administrators who prefer that local MCP servers not be exported or imported at all set `isLocalDevMcpEnabled` to `false`.